A user's `PreToolUse` and `PermissionRequest` hooks in Claude Code can run scripts, and Claude can make edits to those scripts. Since version 2.1.346, such edits are checked. The changelog lists this as a change to existing behavior, and the Claude Code feature that performs the check on Claude's edits is auto mode.